Latency requirements sometimes rule out the usual cure for shallow reasoning in Claude Opus 4.8, which is moving the effort parameter (the intelligence-versus-token-spend control) up to `high` or `xhigh`. In that situation, keep effort at `low` and tell the model what kind of task it faces. A line of targeted guidance can read: "This task involves multistep reasoning. Think carefully through the problem before responding."